Two measures are required before Claude Tag's fetch tool and plain HTTP requests join proxied traffic in being unable to reach a host. One is an environment whose network access setting doesn't allow that host, since in Anthropic-hosted environments this setting decides fetched pages and plain HTTP. The other, which handles requests passing through Agent Proxy, is a block entry: a Bundle domain entry that refuses matching requests. Relying on the block entry alone leaves the fetch tool and plain HTTP route untouched. Claude Enterprise organizations manage such entries with the beta Claude Tag API.